**Agent, environment and session all exist now, and I'd like it to review our auth module. What's the Java for handing a Claude Managed Agents session that task?**

You send the task as a user message event. Build a `BetaManagedAgentsUserMessageEventParams` with the text in `.addTextContent(...)`, attach it to an `EventSendParams` builder using `.addEvent(...)`, and pass the result to `send` with the session ID. The session's event stream must be open first, since it only delivers events that occur after it opens.

```java
try (var stream = client.beta().sessions().events().streamStreaming(session.id())) {
    client.beta().sessions().events().send(session.id(), EventSendParams.builder()
        .addEvent(BetaManagedAgentsUserMessageEventParams.builder()
            .addTextContent("Review the auth module")
            .build())
        .build());
    // read events from stream here
}
```

Both params classes of this beta API are imported from `com.anthropic.models.beta.sessions.events`.